**Quick one: two dated headers exist for `fallbacks`. Which do I need for an explicit model list?**

Either works. Server-side fallback (the Claude API beta that retries classifier-refused requests on another model) accepts a list of models under both `server-side-fallback-2026-07-01` and `server-side-fallback-2026-06-01`.

They differ on `"default"`, the value that lets Anthropic's routing choose the model. The July header, `server-side-fallback-2026-07-01`, takes it. The June header, `server-side-fallback-2026-06-01`, answers it with a 400 error, which makes that beta list-only.

Those two are the complete set. Send any other `server-side-fallback` beta and the `fallbacks` field returns a 400 error, so check the date string if you see one unexpectedly.